Every reminder text that a veterinary clinic's booking system drafts is saved as a database row with four columns copied from the model's reply. The developer, about to trial `claude-sonnet-4-6` with the existing OpenAI Python SDK code, began writing a shim to fill those columns by hand in case the values went missing.

The shim is unnecessary. Anthropic's OpenAI SDK compatibility layer, which accepts OpenAI SDK calls at the Claude API base URL, fully supports the top-level response fields `id`, `object`, `created` and `model`. The row can be built straight from the response:

```python
import os
from openai import OpenAI

client = OpenAI(
    api_key=os.environ.get("ANTHROPIC_API_KEY"),
    base_url="https://api.anthropic.com/v1/",
)
response = client.chat.completions.create(
    model="claude-sonnet-4-6",
    messages=[{"role": "user", "content": "Draft a vaccination reminder for a cat named Miso."}],
)
row = (response.id, response.object, response.created, response.model)
```

The layer is mainly intended for testing and comparing models, and for most use cases it is not considered production-ready.